One refused setting is enough to leave a freshly set-up Slack channel with nothing stored. In the Claude Tag API, a beta that only Claude Enterprise organizations can use, the channel itself survives the failure. Two recoveries work once the bad value is fixed: a change to the channel's settings, or a repeat of the setup request. The response has status `400`, a message in the form `settings.{setting}: {reason}` that names the setting and the reason, and the error code `slack_channel_set_up_settings_refused`.